`import Anthropic from "@anthropic-ai/sdk";` loads the client class for calling the Claude API from TypeScript. The import has no curly braces because `Anthropic` is the package's default export. The package itself comes from npm and has to be added to the project first.

```bash
npm install @anthropic-ai/sdk
```

```typescript
import Anthropic from "@anthropic-ai/sdk";

const client = new Anthropic();
```